Claude's access can grow even after manual edits in claude.ai and Slack are mostly locked. A useful, though partial, safeguard is a pipeline step that takes every Claude Tag Bundle (the object granting Claude access) and compares four things against the values the pipeline set: repositories, plugins, credentials, and domains. The step matters for Claude Enterprise organizations using the beta Claude Tag API because Claude Tag read-only mode permits some Bundle changes by people.